**Q: My `spawn-runner` hook failed for a Claude Code session. Where does the error show up?**

It appears in the environment's **Activity** tab. In Claude Code self-hosted environments (public beta, Team and Enterprise plans), the orchestrator runs your `spawn-runner` hook to boot one on-demand runner per queued session. After a retryable hook failure, the session backs off and is listed as **Queued**. Once it is blocked from spawning, it is listed as **Failed**. Expand the session in either state to read its spawn error, which is the last 512 characters of the hook's stderr. Make the final thing your hook writes to stderr an error someone can act on, and never include secrets in it.